Lucía's TypeScript app approves some agent actions almost instantly through its own approval function. A second, slower piece of code also looks at each request for permission. When the slower code crashes, the action is sometimes stopped and sometimes not.

Timing explains it. In the Claude Agent SDK, the slower code is a `PermissionRequest` hook, a callback that runs on that agent event, and the approval function is her `canUseTool` callback. Her matcher sets `onFailure: "block"`, which blocks an action when a callback fails and requires TypeScript Agent SDK v0.3.317 or later (`on_failure="block"` in Python Agent SDK v0.2.177 or later). For `PermissionRequest`, the block counts only if it arrives before `canUseTool` answers. If `canUseTool` has already answered when the hook fails, the block has no effect.